**Q: Say something breaks in production. What steps would Claude Code take, and what happens if it guesses the cause wrong?**

Anthropic's article on the key benefits of agentic coding describes this scenario. An agentic system like Claude Code, which carries out development tasks autonomously, analyzes the error report, searches the relevant log files, and traces the issue across multiple services. In the article's example, it identifies the root cause in a shared library. It then generates a fix that doesn't break dependent systems, creates comprehensive test coverage for the edge case, and prepares a pull request with detailed documentation. If its first hypothesis proves wrong, Anthropic says, it pivots to alternative explanations rather than stopping.